**Claude Mythos Preview: always thinking, with an extended thinking option**

Claude Mythos Preview can't have its thinking turned off. The Claude API answers `thinking: {"type": "disabled"}` with a 400 and this text:

```text
"thinking.type.disabled" is not supported for this model. Thinking defaults to adaptive mode when not specified; use "thinking.type.enabled" with "budget_tokens" for extended thinking.
```

Omitting the `thinking` field clears the error and gives adaptive mode. The second half of the message reflects something unique: Claude Mythos Preview is the only always-on model that also accepts extended thinking.